"The AI investment firm," a guide from Anthropic, attributes three capabilities to Claude in front-office research and diligence. Claude can update models, that is, the financial models that analysts and deal teams maintain. It can use connectors, which link it to other systems, to pull the data it needs. It can also run scheduled tasks overnight.